**Does Claude write Word documents for finance work, or just spreadsheets?**

I'd written Claude for Financial Services off as an Excel helper. But I have a quarterly letter to investors and a diligence write-up due. Any use there?

**Answer:** Word is covered as well as Excel, and both of your documents fit. In Word, Claude for Financial Services can produce portfolio update letters, which matches your quarterly letter, and it can create due diligence reports with structured findings, which matches the write-up. Beyond those two, it drafts investment memos and committee presentations, and it generates market research summaries.